**GitHub Enterprise Server repositories in Claude Tag**

GitHub Enterprise Server (GHE) repositories aren't covered by the github.com GitHub App install. When Claude Tag says in a Slack channel that it can't reach a repository hosted on GitHub Enterprise Server, checking the github.com installation won't explain the failure. Confirm that the GHE host is registered instead. This check takes the place of the GitHub App installation check used for github.com repositories.